`build-mcp-server`, the entry skill of Anthropic's mcp-server-dev plugin, chooses a tool-design pattern from the number of distinct actions a Model Context Protocol (MCP) server exposes. With under about 15 actions, it recommends one tool per action, so each operation gets a dedicated tool. With dozens to hundreds of actions, as happens when wrapping a large API surface, it recommends what it calls the search + execute pattern.